`.GetNextPage()` is a helper method on the page object that a `.List()` call returns in the Anthropic Go SDK. A method such as `client.Messages.Batches.List()` retrieves one page as a standard response object, with the items in `page.Data`. Manual paging loops while `page != nil`, reassigns `page` and `err` from `page.GetNextPage()`, and checks `err` after the loop.

```go
page, err := client.Messages.Batches.List(context.TODO(), anthropic.MessageBatchListParams{
	Limit: anthropic.Int(20),
})
for page != nil {
	for _, batch := range page.Data {
		fmt.Println(batch.ID)
	}
	page, err = page.GetNextPage()
}
if err != nil {
	panic(err.Error())
}
```